A ferry operator's developer has finished a script that gives Claude timetable tools in Slack, and she wants a preflight checklist before the first run. The script calls the Bundle endpoints of the Claude Tag API, a beta for Claude Enterprise organizations only. A Bundle is a named set of access for Claude, attached to a Slack channel or workspace.

Her checklist has three items. First come the general Claude Tag API prerequisites. Second is an Enterprise Admin API key in `ANTHROPIC_API_KEY` with the right scopes: `read:claude_tag` lets the script look Bundles up, and `write:claude_tag` lets it make changes such as attaching one. Third, the destination channel or workspace must already be set up, because only set-up ones have an ID in the API. A newly created harbor-ops channel that nobody has set up stays out of reach, since attaching a Bundle never performs that setup.